**How long does a session transcript stick around?**

*Just curious how Claude Managed Agents treats data. Does a transcript vanish when the session goes idle, and does zero data retention cover any of this?*

Transcripts don't vanish on their own. Sessions are stateful resources, and their transcripts persist until you delete them. Claude Managed Agents, which is in beta, is not eligible for zero data retention (ZDR). One exception exists: self-hosted Managed Agents under Legacy ZDR. Event deltas, the live preview of response text, share this status, even though the preview events themselves never enter the event history. The data handling applies to three endpoints: `/v1/agents`, `/v1/sessions`, and `/v1/environments`.